**Two Claude Enterprise orgs, one key for Academy data?**

*We have a parent org and a subsidiary org. Also, who issues the key?*

One key won't cover both. Claude Academy enrollments (each a member's record in one course) are read through the Admin API with an Enterprise Admin API key that has the `read:academy` scope, and that key reads only the organization it was created in. You need a key from each organization.

The person to ask is each organization's primary owner, who creates the key in claude.ai. It must have the scope from the start, because `read:academy` can't be added to an existing key. The endpoint also isn't available to an organization with HIPAA readiness enabled.